**Saving scripts when a Claude Managed Agents session hits its cap**

Order of operations decides whether scripts survive at the spending cap of a Claude Managed Agents session with async tools. Answering a waiting call first gives that thread a result, which is too late. At risk are scripts paused by the server over the agent's large unread output, and any script that calls again after its first budget error. Separately, MCP Tasks are cancelled and their scripts ended when they are all that runs on a thread. To preserve the scripts at risk, raise or remove the session's `budget` ahead of any result for an open call on their thread.